**Glossary: success criteria for Claude's legal summaries**

A success criterion is a quality that a team agrees to look for when it assesses output. Legal summarization with Claude needs such criteria settled before building starts, because summaries are notoriously difficult to grade. Clear-cut, objective metrics are often missing, and readers differ in what they value. Six criteria are worth considering.

**Factual correctness.** The summary gives an accurate account of the document's facts, legal concepts and key points. A summary that states the wrong end date for a lease misses this criterion.

**Legal precision.** Terminology is correct, references to statutes, case law or regulations are correct, and both align with legal standards. A misnamed statute is a precision failure even when the document's facts are reported accurately.

**Conciseness.** The legal document is condensed to its essential points, and no important detail disappears along the way. Shortness alone does not satisfy it.

**Consistency.** When several documents are summarized, Claude should keep one structure and one approach across all of the summaries. This criterion is checked over a set of outputs.

**Readability.** The text is clear and easy to understand. The audience matters here: when readers are not legal experts, the summary should leave out legal jargon that could confuse them.

**Bias and fairness.** The legal arguments and positions are depicted fairly and without bias. A summary of a dispute that strengthens one party's argument and plays down the other's does not meet it.

The criteria can be applied separately to one summary. A reviewer may find it factually correct and concise, yet too full of jargon for a client who has no legal training.